A CSV/XLSX upload gives full functionality for building reports in Anthropic's Small Business plugin, where `report-builder` asks for just one data source of any kind to run connected. Three other skills have no connector requirement at all. Reviewing a contract is done mainly by uploading the file to `contract-review`; writing a job post is fully standalone in `job-post-builder`; and whatever data exists, or whatever the owner pastes in, is enough for `business-pulse`.